**`tool_result` with `status: "running"` in a helper replay**

A `tool_result` block with `status: "running"` is used with async tools. When the SDK thread helper for Claude API message threads (beta) replays a conversation, meaning it resends everything in a new create request, it sends this block just as you sent it. The same holds for a later block for such a call. One failure case needs action from your code: if a call to the helper fails before a response starts, for example with an API error, the helper drops the messages given to that call. Send them again.